# Agent ideas for everyday workplace jobs in the Agent SDK workshop

Anthropic's Agent SDK workshop (anthropics/agent-sdk-workshop) comes with a tool library and offers ten one-line agent ideas that can be built on that library as it stands. Every idea is described by a job, a set of tool categories and one or two sub-agents. A tool category is a named group of tools in the library, and the ten ideas draw on six of them: `knowledge`, `schedule`, `memory`, `support`, `code` and `ops`. A sub-agent is a named helper agent that the main agent works with, and five appear across the list: `researcher`, `verifier`, `classifier`, `writer` and `summarizer`.

Three of the ten serve employees in their daily work.

The **Onboarding buddy** is aimed at new hires. It helps them locate docs, find people and learn their next steps. Its tool categories are `knowledge`, `schedule` and `memory`, and it has a single sub-agent, `researcher`.

The **Internal help desk** takes questions from employees and routes them against internal docs. It shares `knowledge` and `memory` with the Onboarding buddy but has no `schedule`, and it pairs `classifier` with `researcher`.

The **Meeting debrief** starts from rough meeting notes and produces action items along with follow-up emails. It keeps `knowledge` and `schedule`, leaves out `memory`, and relies on a different pair of sub-agents, `summarizer` and `writer`.

Placed side by side, the three show how the mapping shifts with the job. All of them list `knowledge`. The two that help people find information, the Onboarding buddy and the Internal help desk, both include `researcher` and `memory`. The one whose output is written text, the Meeting debrief, is the only one of the three with `writer`.